# Reference: the Claude Tag version setting

**What it is.** **Claude Tag version** is a setting on a Slack workspace's or channel's page in Claude Tag admin settings. A workspace or channel configured this way is called a scope.

**Who sees it.** Every workspace and channel page has it on the Enterprise plan. Team organizations have it when their Slack configuration can't be expressed as one on-or-off choice. In both cases the **Slack** page shows **Respond in all channels** rather than **Respond in channels**, and each page also has its own enable switch.

**Where it is.** The setting sits on the page's **Advanced** tab. It's unavailable while Claude Tag is off for that scope.

**Values.**

- **New** is Claude Tag. Bundles, skills, and custom instructions apply.
- **Inherit** takes the parent's value. Selecting it wipes the scope's own setting completely, which means the scope also follows its parent on whether Claude is on or off. The **Slack** page doesn't list this value.
- **Legacy (disabled)** is the earlier per-user Claude in Slack. Someone who mentions Claude in a channel gets a notice or no reply instead of an answer. Only a scope that's still set to this value on its own page lists it.

**Undoing a change.** Moving a workspace or channel between **New** and **Inherit** is reversible in either direction.